An engineering manager planning a model budget wants to know how another company weighs its top-scoring model against one that is attractive on speed and price. Netomi's evaluation of five frontier models in Cortex, the Claude-powered interface in its ADX Studio product, offers one case. CEO Puneet Mehta said Claude Fable 5.2 came out ahead, and he added that Claude Opus 5.5 also performed strongly, "with attractive speed and economics compared with our existing models." That comparison is against the models Netomi already used. As for which model gets the hardest work, Mehta said Netomi was working toward making Fable the default for Cortex's most demanding reasoning. He described this as a goal in progress at the time of the interview, not a completed switch.